**Q: Knowing where my tokens went is useful, but I'd like advice too. Does the session-report skill suggest what to change, and where would I find that in the page?**

It does, at the bottom of the page. Anthropic's session-report skill for Claude Code tells Claude to fill the template's `<!-- AGENT: optimizations -->` block with 1–4 suggestions, each in a `<div class="callout">` element and each tied to specific rows of the data. The skill's example reads: "`/weekly-status` spawned 7 subagents for 8.1% of total — scope it to fewer parallel agents". While making these edits, Claude is told not to restructure the page's existing sections.